**`__schema` introspection in Linear's GraphQL API**

`__schema` is the introspection field used to list the root fields of the Linear GraphQL API, meaning its top-level queries and mutations. In the example given by the `linear-api` skill of Anthropic's claude-tag-plugins repository, `queryType` returns each query field's `name` and `description`, while `mutationType` returns each mutation field's `name` only.

```graphql
{ __schema { queryType { fields { name description } } mutationType { fields { name } } } }
```